Imagine precision improving in `v2` of a Claude app after a prompt rewrite. The numbers in the claude-api skill's eval report show the movement, but numbers alone do not tell the user what caused it. The cause appears in the Harness Changes panel only if someone wrote down the edit and the reason for it in the variant's directory. When that note is missing, the user sees a moved metric with no explanation. The note is expected in every non-baseline variant and is named `change.md`.